**I'm debugging a Claude Managed Agents session where agents message each other across threads. Which events show the traffic, and where does each one land?**

Three events from the beta session event stream matter here, and each is written to a specific place.

When an agent-to-agent message arrives, `BetaManagedAgentsAgentThreadMessageReceivedEvent` is written to the target thread's input stream. This is the delivery event. On the other side, `BetaManagedAgentsAgentThreadMessageSentEvent` is emitted to the sender's output stream when the message is sent, and it exists for observability.

New child threads are announced by `BetaManagedAgentsSessionThreadCreatedEvent`. It is written to the parent thread's output stream, so clients observing the session see the child being created.